**Q: I've been hunting through Claude Enterprise Analytics for the report that shows ROI per skill. Where is it hiding?**

There isn't one in the product at present. You do the calculation in a spreadsheet:

1. Export the skills table to CSV from the Skills view in Analytics.
2. Give each skill a value per run, meaning a rough estimate of what the finished task is worth, such as the employee time it replaces.
3. Compute net value as (value per run − cost per use) × total uses.

Say prepping a sales call is worth about $20 to you and the call-prep skill costs $0.90 per run. Each use nets $19.10, and multiplying that by total uses gives what the skill has generated.